"Can we even use these steps?" asks a developer at a veterinary clinic chain, whose appointment system was hooked up to Claude as an early trial and now holds a wrong identifier. The answer depends on what kind of MCP tunnel it is and which release it runs.

A tunnel in claude.ai is a research preview tunnel when its page has a **Beta** badge, shows **Beta token**, or lacks a **Connect tokens** section. Any one of these signs is enough. For such a tunnel, the Claude Enterprise procedure for correcting a wrong tunnel domain or ID works only on release 3.0.0 or later.

If the clinic's install runs an earlier release, the developer doesn't follow that procedure. The two options are upgrading from research preview or contacting the Anthropic account team.